**Q: We're pulling server listings out of the official MCP Registry for our own catalog. Malware and spam are against the rules there, so the data's already clean, right?**

No. The official Model Context Protocol (MCP) Registry does remove malware, spam, illegal content and non-functioning servers under its policy, but it makes no guarantees about moderation. As a consumer of its data, you should assume minimal-to-no moderation. At any moment the registry may hold servers that qualify for removal but that nobody has removed yet. Treat whatever you scrape from `registry.modelcontextprotocol.io` with that in mind: the presence of a server in your scraped data does not show that it was checked against the policy.